Update Slack Channel is the beta Claude API endpoint that changes the Claude Tag settings a Slack channel stores.

```
POST /v1/organizations/claude_tag/slack_channels/{id}
```

The update is partial. A setting left out of the request is unchanged, and a setting sent as null is cleared, so the channel inherits it. If any value is refused, none of the request's settings is stored. A group direct message takes no settings and returns 400.